Rigorous output and unrequested refactoring can both turn up when Claude Fable 5 runs at the same setting. On the positive side, that setting often brings excellent verification and sophisticated reasoning. On the negative side, a routine task can receive more deliberation and context gathering than it requires, plus code tidying that was never asked for. The setting behind both sets of behavior is higher effort, effort being the control that trades intelligence against latency and cost.